**The `!` bash-mode prompt and the sandbox**

The `!` bash-mode prompt is where a Claude Code user types shell commands directly. Claude Code 2.1.260 (September 3, 2026) changed those typed commands to run outside the sandbox, like commands typed into one's own terminal. The change held even with strict sandbox mode on, which is this setting:

```
sandbox.allowUnsandboxedCommands: false
```

Strict mode therefore did not confine commands entered after `!` in that release.